A game studio generates character dialogue with Claude through Bedrock. Nobody on the team remembers setting a region when they wrote the client code a year ago, yet it has always worked. They are about to upgrade the `anthropic` Python SDK from 0.x to 1.x.

That history is a reason to review the code. Clients created with `AnthropicBedrock` or `AsyncAnthropicBedrock` under 0.x may rely on the old region fallback, where a region is used although the code never named one. Both classes are on the list of things to review when moving to 1.x.

```bash
rg -n -F -e "AnthropicBedrock(" -e "AsyncAnthropicBedrock(" src/
```

For each construction site, a developer checks whether the region comes from that old fallback and notes the clients that depend on it. The `anthropic[bedrock]` extra in their requirements is unchanged by the upgrade.